A user researcher has a folder full of customer interview transcripts and owes her team a written report of the themes. She needs a document people can read, assembled from many files.

Anthropic's deployment guide recommends Claude Cowork, the desktop surface for knowledge work, when the output is a deliverable rather than an answer. That covers research, analysis, or a finished document, deck or spreadsheet built from many sources. Cowork supports this with folder access, enterprise connectors, the browser, skills, scheduled tasks and plugins.

Turning a folder of interview transcripts into a themed findings doc is one of the guide's examples. It gives two more: building a competitive landscape from a dozen vendor sites and their recent announcements, and a scheduled Friday-morning task, such as a weekly revenue report, that pulls metrics from connected tools and drops a formatted brief into a shared folder.